**Questions a research lab asks before funding Claude API usage**

*Will we pay a fixed amount each month?*
Billing follows actual monthly usage, so a month of heavy experiments costs more than a quiet one. All payments are in USD, and both credit card and invoicing options exist.

*Do academics get a lower price?*
Academic and research discounts might be available, but a lab should not write one into a grant budget before it has been confirmed. Volume discounts are also uncertain: they might be available to high-volume users and are negotiated case by case. A lab that runs a high-volume agent application can ask Anthropic's enterprise sales team about custom pricing.

*Does moving up a usage tier make tokens cheaper?*
It does not. A usage tier sets rate limits, which affect how many requests the lab can make. Start has entry-level limits, Build raises them for growing applications, and Scale has the highest standard limits, meant for production workloads. All three pay the published model prices. Limits beyond Scale require contacting the sales team.

*How can the principal investigator see what the group is using?*
The Claude Console provides usage tracking. Watching token consumption over time shows where optimization is possible, for example an experiment that consumes far more tokens than its neighbors.

*Our agent resends the same long coding manual with every transcript it labels. Can that cost less?*
Prompt caching reduces the cost of repeated context like that manual. The saving depends on the model, because each Claude model has its own cache read price, so the lab should budget with the rate of the model it actually uses.